**I kicked off a Claude Code background session in a scratch folder, a cleanup job wiped the folder, and I got an error about the working directory. What happened to the session?**

It never started. If the directory you launched from is removed while a background session is still starting up, Claude Code declines to start the session and tells you which directory went missing:

```text
Couldn't start a background session (working directory no longer exists or is not accessible: /tmp/demo)
```

You have two ways forward. Create the named directory again and retry, or dispatch the session from some other directory that exists.